**Two edits that connect a set of tools**

Mei maintains an MCP (Model Context Protocol) server for a travel agency. One tool starts an itinerary, a second adds hotel stays, and a third reads the plan back. The second and third tools currently have no reliable way to know which itinerary is meant, and she wants to know how much code has to change.

Handles solve this with changes in two places. A handle is an ID that the server gives Claude for a record and that Claude sends back later.

1. In each tool that creates a new record, generate a unique ID, save the record under that ID, and return the ID to Claude. For Mei, this is the itinerary-starting tool.
2. In each tool that reads or changes the record, add the ID as an input and use it to find the record. That covers both the hotel tool and the read-back tool.